Does the value proposition land, is the tone right, and does the headline stand out from competitors? These are the questions an Anthropic growth marketer asks of each headline while riffing back and forth with Claude on Google Ads copy. He calls Claude a great partner for brainstorming that does not always get things right the first time. The examples and copy fed to it were written together with Anthropic's copywriting and product marketing teams, according to him. The marketer is Austin Lau, quoted in Anthropic's January 2026 article on his Claude Code workflows.